Half the tables that Marcus looks after as a data steward have no explanation and no named owner in his company's DataHub catalog, and one old table should be marked as retired so analysts stop relying on it. He wants help making these edits.

The skill for this is `datahub-enrich`, one of the skills in the DataHub Skills plugin from the Claude marketplace. It is used when someone wants to add or update metadata in DataHub, that is, the information recorded about the data. The kinds of metadata it handles include descriptions, tags, glossary terms, ownership, deprecation, domains, data products, structured properties and documents. Marcus's three chores match three items on that list: the missing explanations are descriptions, the missing owners are ownership, and retiring the old table is deprecation.